**Reading raw PCM audio with the Zoom Video SDK on Linux**

To process raw audio, a Linux application needs the samples, their size, their rate, their channel layout and a timestamp. According to the Zoom plugin's API reference (anthropics/knowledge-work-plugins), the Zoom Video SDK supplies samples as 16-bit PCM, measures length in bytes, states the rate in Hz, and encodes channels as 1 for mono or 2 for stereo. All five values come from one class, `AudioRawData`, through these methods:

```cpp
virtual char* GetBuffer() = 0;           // PCM 16-bit buffer
virtual unsigned int GetBufferLen() = 0; // Buffer length in bytes
virtual unsigned int GetSampleRate() = 0;// Sample rate (Hz)
virtual unsigned int GetChannelNum() = 0;// Channels (1=mono, 2=stereo)
virtual unsigned long long GetTimeStamp() = 0;
```